**`drop_block` and `error` in preserved thinking**

`drop_block` and `error` name the two outcomes when an integration rewrites earlier turns between requests to a preserved-thinking model, such as Claude Fable 5.1, Opus 5.5 or Sonnet 5.5. On these models the Claude API requires each replayed `thinking` block to match the conversation recorded in its `signature`, and a rewrite breaks that match. With `drop_block`, the reasoning after the edit point is lost. With `error`, the request fails. Truncating the history or re-rendering the `system` prompt are examples of rewrites that lead to one of these outcomes.